Linking Timebase Historian tags to the properties of a Timebase Atlas model involves several steps: the tags are found, they are matched to instances and properties, binding paths are worked out for a whole series, and property ranges and pins are checked. The Claude marketplace listing for the Timebase Atlas plugin assigns this work to the component called bind-historian-tags.